**Can a manager see quiz scores from Claude Academy enrollments?**

No. A request for quiz scores, the number of attempts, hours spent, or a lesson-by-lesson completion percentage can't be met from enrollment records, because those details aren't included. A dashboard can instead show whether each member enrolled, started, completed or withdrew from a course and whether they hold its badge. That is the level of detail in the Claude Academy enrollments that the Admin API lists at `GET /v1/organizations/academy/enrollments`.